How often do the reviewers disagree with the agent? Daniel manages a fraud desk and has been asking his analysts to tally disagreements in a spreadsheet.

The Claude Cookbook fraud-review example for Claude Managed Agents and MongoDB Atlas already records both opinions. When a case goes to a person, it gets an `escalated_to_human` event in the `audit_events` collection. That event's `event_data` stores the agent's `recommended_decision` next to the `human_decision`. For the example case `txn-review-struct`, the event had `severity=warning`, both sides said reject, and the decision record showed `reviewed_by=human`.

Counting overrides is a comparison of the two fields. In the Python code below, `db` is the `pymongo` database and `run_start` is the time the run began.

```python
audits = list(db["audit_events"].find({"timestamp": {"$gte": run_start}}, {"_id": 0}))
overrides = [
    a
    for a in audits
    if a["event_type"] == "escalated_to_human"
    and a["event_data"].get("human_decision") != a["event_data"].get("recommended_decision")
]
```